`temperature`, `top_p`, and `top_k`, the sampling parameters of a Claude API request, are limited while thinking is on. That applies to extended thinking, the deprecated `"enabled"` thinking type used on models such as Claude Opus 4.5 and Claude Haiku 4.5. A second restriction falls on `tool_choice`, for which extended thinking supports just two options, `auto` and `none`.